**I checked the Python in the long-horizon coding agent demo and the session length defaults to 7 hours, so I shouldn't need to change anything. Is that right?**

Not if the Makefile still carries the old default. LEARNINGS.md in `anthropics/riv2025-long-horizon-coding-agent-demo` confirms that the Python code defaults to `7.0`, but only when the environment variable is absent. The Makefile was overriding it with a lower value, `SESSION_DURATION_HOURS ?= 1.0`, which gave the agent only 1 hour. By the document's estimate, a typical full-stack build takes 2–6 hours, so that default was too short.

The fix is to raise the value in the Makefile:

```makefile
SESSION_DURATION_HOURS ?= 7.0
```